`session.status_idle` does not prove that a Claude Managed Agents session (beta) has finished its task. The shell session loop for Anthropic's `ant` CLI breaks at the first such event regardless of the reason. When `stop_reason.type` is `requires_action`, the session is waiting on the user, for example on a call paused for approval. Such a call can be answered by attaching a terminal to the session by its ID:

```sh
ant beta:sessions connect sesn_011CZkZAtmR3yMPDzynEDxu7
```